"Anthropic keeps our exported traces" reads a slide in the onboarding deck for a plant-care app. The developer updating the deck wants an accurate summary of how that trace data is handled.

The slide describes OpenTelemetry API tracing on Claude Platform, and its claim is wrong. After the Claude API delivers spans (records of model requests and tool uses), the service that the team chose holds them outside Anthropic, under that service's retention and access controls. The corrected slide can add two statuses. For zero data retention (ZDR), the feature is eligible, with restrictions that apply to Covered Models. Spans take the ZDR eligibility of the feature that produces them, and Claude Managed Agents isn't eligible. For HIPAA, the status is not eligible, although HIPAA organizations can export metadata.